**Can I confine Claude's web fetch tool to one folder of a site?** Something like only pages under `/blog`.

A domain filter can't do that for web fetch. On the Claude API, web fetch matches `allowed_domains` and `blocked_domains` entries on the domain only, and an entry that includes a path never matches a web fetch URL. For web fetch, write `example.com` without the path.

Web search is the tool that supports subpaths. There an entry matches anything after the path, so `example.com/blog` matches `example.com/blog/post-1`:

```json
{
  "type": "web_search_20250305",
  "name": "web_search",
  "allowed_domains": ["example.com/blog"]
}
```